The computer use tool, which gives Claude screenshot, mouse, and keyboard control of a desktop, is offered through the Messages API on Microsoft Foundry hosted on Azure. It is available there for Claude Opus 5.5, Opus 5, Opus 4.8, Sonnet 5.6, Sonnet 5.5, Sonnet 5, and Haiku 5.5. Claude Haiku 4.5 is the single model in beta on this platform. Microsoft Foundry hosted on Anthropic has a separate, longer model list.